The Spacefast plugin for Claude accepts work from two starting points, according to its listing in the Claude marketplace. A user can build the item within the conversation, or can bring something they already made. In both cases the next step is the same: the user publishes it with Spacefast. The kinds of work that the listing names are websites, dashboards, reports and small web tools.